Recounting tokens is a required step in any migration to Claude Haiku 5.5, whichever Haiku model the Messages API code starts from. Three things change the numbers. Identical text counts as more tokens, approximately 30 percent more than on Claude Haiku 4.5, with the exact figure depending on content. Requests that leave out `thinking` run with adaptive thinking. Large images count as more visual tokens, which raises cost. After recounting prompts with `model` set to `claude-haiku-5-5`, revisit each `max_tokens` limit and each cost estimate.